# Worked example: reading a Create Invite response from the Claude API

When `POST /v1/organizations/invites` succeeds, the Claude API answers with status 200 and an invite object. This sample shows its shape:

```json
{
  "id": "invite_015gWxCN9Hfg2QhZwTK7Mdeu",
  "accepted_at": "2019-12-27T18:11:19.117Z",
  "created_by": {
    "type": "user_actor",
    "user_id": "user_01WxYzAbCdEfGhJkMnPqRsTu"
  },
  "email": "user@example.com",
  "expires_at": "2024-11-20T23:58:27.427722Z",
  "invited_at": "2024-10-30T23:58:27.427722Z",
  "rbac_group_ids": [
    "string"
  ],
  "role": "admin",
  "status": "pending",
  "type": "invite"
}
```

**What is this object?** The `type` field reads `"invite"`, which is its value for every invite. The `id` in the sample starts with `invite_`.

**Where does it stand?** Here `status` is `"pending"`. The other possible values are `accepted`, `deleted` and `expired`.

**Who sent it?** A User did: `created_by` has the type `user_actor` and carries that person's `user_id`. The sender can also be a service account, an API key or Anthropic, and the field is null if the sender isn't recorded.

**When did things happen?** The timestamps are RFC 3339 datetime strings. `invited_at` records creation, `expires_at` records expiry, and `accepted_at` records acceptance or is null.

**Whom does it cover?** `email` is the invited person's address, `role` is their organization role, and `rbac_group_ids` lists the RBAC groups (Claude Enterprise organizations) to assign on acceptance, or `[]` when there are none.

The sample's `"role": "admin"` is one of the values a response can hold, but it is not among the roles a Create Invite request accepts.